The inventory-planner skill in Anthropic's Small Business plugin recommends including a price question in a vendor email when the last known price is stale. Its example is asking "is this still USD 14.80 a case?" The skill notes that the question costs one line and prevents the variance, a mismatch between expected and billed price, that the `ap-processor` skill would otherwise flag when the bill arrives.